**Anthropic's Verification Portal wants me to pick "Internal use" or "Customer use" for our Google Cloud project. I assume it's a survey field I can edit whenever?**

Treat it as a real decision. The Verification Portal, where you link a cloud account to your Anthropic organization, can ask this question for an AWS account or a Google Cloud project. There are two reasons to get it right the first time. Some access levels work only with **Internal use**, so the answer can affect what the linked project can get. You also can't edit the choice on your own afterward, because a change has to go through Anthropic support. If your company has both uses, keep internal use and customer use in separate accounts or projects.